**Q: I'm new to plugins and just came across Claude Md Composer. What kind of thing am I supposed to say for its skill to be used?**

The Claude Md Composer plugin includes a skill called `claude-md-composer`, and the skill's description lists phrases that signal when to use it. It says to use the skill when the user says things such as:

- "audit my CLAUDE.md"
- "my CLAUDE.md is too long"
- "compose a CLAUDE.md"
- "refactor CLAUDE.md"

Three of these phrases name the skill's tasks directly: audit, compose, and refactor. The remaining one, "my CLAUDE.md is too long", is a complaint about length, and it matches the skill's stated purpose of keeping CLAUDE.md files under the token budget.